# Interview question with a model answer: finding an unfamiliar latency option on the Claude API

**Question.** "Your Claude application already uses caching and streaming, and the prompt has been trimmed. How would you look for something new, and how would you judge it?"

**A strong answer.** "I would start with two Claude Platform pages: the release notes and the features overview. In the release notes I would read entries dated since the release of the model our code runs today. Both pages are long, so I would search them instead of reading end to end.

"My filter is whether an item could cut latency by any of five routes: making fewer calls, reaching the first token sooner (a shorter TTFT, time to first token), writing fewer output tokens, producing output faster, or spending less time outside the model.

"After reading a candidate's own page, I would place it in one of three kinds by what it changes. Request and display settings include caching, streaming and thinking display. Loop and output changes affect what the model sees or writes. Tradeoffs, such as effort or model choice, exchange dollars, capability or answers for seconds. Being new earns no exemption from our quality eval."

**Follow-up.** "Suppose the find is a thinking display setting, which controls what streams while the model thinks. What do you measure?"

**Answer.** "Mainly the time until the user first sees anything. I would record time to first text and time to finish next to it, because a display setting can show something early while pushing the actual answer later."

**What the interviewer listens for.** The date filter, all five routes, the three kinds, and the two companion metrics.